**Sandbox or my own bash tool: what rule should I give Claude for picking one?**

Split the work by where the data is. On the Claude API, `code_execution` runs in Anthropic's sandboxed environment and is the choice for general-purpose computation. A client-provided execution tool, meaning one your application runs itself such as bash, is the choice when the task needs the user's local system, files or data. The recommended system prompt for multiple execution environments words it this way:

```text
- Use the code_execution tool for general-purpose computation in Anthropic's sandboxed environment
- Use client-provided execution tools (e.g., bash) when you need access to the user's local system, files, or data
```

Under that rule, a standalone calculation belongs in `code_execution`, and searching the user's project folder belongs in bash.